**Design note: a summary view for Claude API federation rules**

Our platform team wants an internal page that shows one federation rule at a time, so that an engineer can see what the rule matches and when it last changed. A federation rule is the Claude API's authorization rule binding an external OIDC identity to Anthropic.

**Input.** The page takes a single rule ID. These IDs carry the prefix `fdrl_` (for instance `fdrl_01SDCCSbTxrXDpWc1phhtcfK`), so the form can flag an entry that lacks it. The ID goes into the string path parameter `federation_rule_id` of the Get Federation Rule endpoint, `GET /v1/organizations/federation_rules/{federation_rule_id}`, which responds with a `BetaFederationRule` object.

**Credential.** The backend must hold an OAuth access token with the `org:admin` scope. Reusing an Admin API key is ruled out, because this endpoint does not accept one.

**Match panel.** The layout follows the `match` object in the example response, with one row each for `audience`, `condition` and `subject_prefix`. The `claims` member gets a small table of keys and values, because it is a map of strings and not a single value.

**History panel.** The example response supplies a time and an actor ID for three events, and the panel lists them as three rows:

| Event | Timestamp | Actor |
|---|---|---|
| Created | `created_at` | `created_by_actor_id` |
| Updated | `updated_at` | `updated_by_actor_id` |
| Archived | `archived_at` | `archived_by_actor_id` |

Timestamps in the example look like `2024-10-30T23:58:27.427722Z` for `created_at` and `2019-12-27T18:11:19.117Z` for `archived_at`. The number of fractional digits differs between those two, so the parser should handle both forms.